A `url` source in a `document` block makes Claude read a PDF hosted online. It works on platforms that allow URL sources, such as the Claude API, but not on base64-only ones like Amazon Bedrock. In this Python SDK call to the Messages API, the document comes first and the question follows as a text block:

```python
client = anthropic.Anthropic()
message = client.messages.create(
    model="claude-opus-5-6",
    max_tokens=1024,
    messages=[
        {
            "role": "user",
            "content": [
                {
                    "type": "document",
                    "source": {
                        "type": "url",
                        "url": "https://assets.anthropic.com/m/1cd9d098ac3e6467/original/Claude-3-Model-Card-October-Addendum.pdf",
                    },
                },
                {"type": "text", "text": "What are the key findings in this document?"},
            ],
        }
    ],
)
print(message.content)
```